**We gate tool calls in Claude Code with a `PreToolUse` HTTP hook. I assume that if our endpoint hangs, the call is denied. Correct?**

No. On `PreToolUse`, a `command`, `http`, or `mcp_tool` hook that times out doesn't block the tool call, except for hooks whose failure blocks the action. The call carries on through the normal permission flow, so a stalled hook is not a gate.

To block on timeout, set `onFailure: "block"` on the hook. That requires Claude Code v2.1.295 or later, or v2.1.328 or later for `mcp_tool` hooks.

Two cases differ. An Agent SDK callback hook that exceeds its timeout does block the tool call, and `PreToolUse` timeouts work differently if you use Code Mode.